**How to turn a manual task into a Claude Code skill, following OpusClip's method**

OpusClip's revenue team applies one methodology to every workflow it builds with Claude Code, according to Anthropic's case study. A skill is a folder of instructions, scripts and resources that Claude can use for a specific task.

1. **Start with unstructured data.** Drag screenshots, CSVs and text files into Claude Code.
2. **Validate the output.** The team converts a process only once its output has been validated.
3. **Turn the process into a Claude Code skill.** The skill carries the instructions, so it teaches the process while running it and no separate training doc is needed.
4. **Upload the skill to a shared GitHub repo.**

Renewal analysis shows the result. A team member runs:

```
/renewal-analysis
```

Claude Code responds with a checklist of uploads: the contract PDF, the admin dashboard screenshot and the user export CSV. Minutes later the team has a structured renewal brief with a health scorecard, risk assessment, pricing options and call prep scripts. Renewal brief preparation at OpusClip fell from hours to minutes per account and is now fully automated and visible in HubSpot.

The repo also serves as onboarding. New team members clone it on day one and immediately have every workflow the team has built, including these commands:

```
/renewal-analysis
/morning-brief
/call-coaching
```

Skills are not the team's only output. With Claude Code, OpusClip also delivered a customer dashboard prototype with real data in one week, which bought the engineering team time to build the production version.